**What the embedded record on a generated image says**

A marketing asset library displays an origin panel beside each picture. Its developer hopes to fill the panel from data embedded in banners that Claude made, including which team requested them.

On the Claude API, supported media files that Claude produces in the code execution sandbox carry a C2PA Content Credential once downloaded through the Files API. It is a manifest inside the file's metadata, signed cryptographically, and it supplies these details:

- The issuer, which is Anthropic
- A timestamp
- The action description "Claude provided this file at the request of a user and may have created or modified the file contents."

The manifest holds no information about the developer, the organization, or the request. The panel can show the issuer, time, and description from the file, but the requesting team has to come from the library's own records.